The held-out rule governs what an extra hillclimb results page, a static HTML page built beyond `report.html`, is allowed to display. In an eval hillclimb, where a Claude app is improved one round at a time, the session that proposes changes must not see held-out content, meaning content from the test split. The rule has two effects. It limits what the page shows, and whatever the page does show about a test case must not feed the next change.